**Model access before pointing the Claude apps gateway at Amazon Bedrock**

Model access is on by default in Amazon Bedrock's commercial regions, which leaves one account-level step to check before a Claude apps gateway uses a `provider: bedrock` upstream. The step is done once, so it applies only if nobody in the AWS account has completed it yet. It starts in the Amazon Bedrock console, where choosing an Anthropic model from the Model catalog leads to Anthropic's use case form.